**403 Forbidden from an MCP server**

403 Forbidden, as the plugin-dev MCP authentication reference explains it, means that the token sent to a Model Context Protocol server is valid but lacks permissions. For a Claude Code plugin that hits this error, the reference advises checking the token's scope and permissions and verifying the workspace or tenant ID. It adds that admin approval may be needed.